**Q: Say one turn asks for a navigate, a click and a screenshot, plus a call to my own non-browser tool. If the navigate gets refused, what does the tool runner do with the rest?**

The click and the screenshot don't run, and your own tool does. The beta tool runner in the Anthropic TypeScript SDK (`beta.messages.toolRunner`) runs a turn's browser toolset (`browser_toolset_20260801`) actions in order and stops at the first one that fails or is refused. In your case that is the `navigate`, so the later `left_click` and `screenshot` calls are never executed.

The stop applies only to the browser actions. Other tools called in the same turn still run, whether the browser action was refused or failed.